**Upload first, then reference the file by ID**

A file reaches a Managed Agents session in two steps: it is uploaded, and afterwards its ID is handed to the session. The second step uses the Claude API's beta Add Session Resource call (`POST /v1/sessions/{session_id}/resources`), whose JSON body must identify the uploaded file with a string between 1 and 128 characters long, for example `file_011CNha8iCJcU1wXNR6q4V8w`. The required field that carries this identifier is named `file_id`.